**A class for the inputs, a function for the work (Java)**

Java tools for Claude's tool runner (beta), the SDK's automatic tool loop, are split in two. A class with public fields states what the tool accepts, with a class-level `@JsonClassDescription` explaining the tool and a `@JsonPropertyDescription` on every public field explaining that parameter. A function does the work when Claude calls the tool. The Claude Java SDK joins the two halves in a `BetaRunnableTool`.

```java
@JsonClassDescription("Add two numbers together")
static class CalculateSum {
    @JsonPropertyDescription("First number")
    public double a;

    @JsonPropertyDescription("Second number")
    public double b;
}

BetaRunnableTool calculateSum = BetaRunnableTool.of(
    CalculateSum.class,
    input -> BetaToolResultBlockParam.Content.ofString(String.valueOf(input.a + input.b)));
```